**Built a Linked billing app on Claude Platform OAuth during a hackathon, mostly to learn. We may ship it, rework it, or scrap it. Which of those are actually open to me?**

All three. As the developer of a Linked billing app, you can publish it if the team decides to ship, change it if it needs rework, or delete it if the idea is dropped.

Before choosing to ship, weigh one warning: Claude Platform OAuth is a Beta Service, provided as prerelease software under your agreement with Anthropic. Endpoints, parameters, and behavior can change while the beta runs, and it might not be suitable for production use.